A farm-management app lets Claude write and run scripts that turn soil-sensor readings into irrigation plans. To estimate what those runs cost, the developer has been counting them in the app's own database. Anthropic's figures are available instead from the cost endpoint of the legacy Usage and Cost API, open to Claude Console organizations with Admin API credentials:

```bash
curl "https://api.anthropic.com/v1/organizations/cost_report?\
starting_at=2025-01-01T00:00:00Z&\
ending_at=2025-01-31T00:00:00Z&\
group_by[]=description" \
  -H "anthropic-version: 2026-10-21" \
  -H "x-api-key: $ANTHROPIC_ADMIN_KEY"
```

In the response, code execution costs are grouped under `Code Execution Usage` in the description field, so the script picks out entries with that text. Searching the usage endpoint, `/v1/organizations/usage_report/messages`, would not help, since code execution is not part of what it reports.